No beta opt-in is involved in uploading files to Claude from PHP, provided the installed Anthropic PHP SDK is release 0.43.0 or newer. The Claude Files API has left beta, and the supported way to reach it is the `$client->files` property with no beta header on the request. A team whose code still attaches the old header, `files-api-2025-04-14`, should first confirm the SDK meets that version floor and then move its upload calls to `$client->files->upload()` without the header.